**Q: How can I see the name and size of a file that a Claude Skill generated?**

If you are working from the Claude Cookbook tutorial "Introduction to Claude Skills" (October 14, 2025), use `get_file_info(client, file_id)` from the cookbook's local Python module `file_utils`. It returns metadata with the keys `filename`, `size` and `created_at`. The tutorial divides `size` by 1024 to display KB, and it tests `if info:` before touching any key.

```python
from file_utils import extract_file_ids, get_file_info

for file_id in extract_file_ids(excel_response):
    info = get_file_info(client, file_id)
    if info:
        print(f"Filename: {info['filename']}")
        print(f"Size: {info['size'] / 1024:.1f} KB")
        print(f"Created: {info['created_at']}")
```

In this snippet, `client` is the Python SDK's `Anthropic` client and `excel_response` is the beta Messages API response from a request that used the `xlsx` Excel skill.